**Q: We run Claude Desktop through our own third-party setup. Can we show people something like "82% of $500 used this month" near where they type?**

Yes. Claude Desktop on third-party (3P) has a status line: one line of your organization's own text, shown above the message box in the Claude and Code tabs. Budget used is a typical use, and a data-handling label is another. You supply the text through a program that you install on each user's device. Claude Desktop runs that program and displays the first line it prints, so whatever the program can work out can appear there. The status line needs Claude Desktop 4.4212.0 or later and stays off until you set the `sessionStatusLine` configuration key.